**Q: Is being on a Claude Team or Enterprise plan enough to use Code Review, or can organization settings rule it out?**

The plan is required, but some configurations still exclude an organization from Code Review, Claude's review feature for GitHub pull requests:

- **Zero Data Retention:** Code Review isn't available to organizations that have it enabled.
- **HIPAA configuration:** Code Review isn't available to organizations that have it applied.
- **Customer-managed encryption keys (CMEK):** Code Review isn't yet available to organizations that use them.

There is also a contractual limit to know about: Code Review isn't covered under Anthropic's Business Associate Agreement (BAA). Check all of these points before starting setup.